**Storing and looking up actions in the email-agent demo**

When the chat agent in the email-agent demo (anthropics/claude-agent-sdk-demos, Actions Specification v2) creates an action instance from a template, the instance is saved in memory with its `instanceId` as the key, which is the job of `registerInstance(instance)`. Reading it back by that ID uses `getInstance(instanceId)`. For templates, a single config comes from `getTemplate(id)` and the full list of loaded configs from `getAllTemplates()`. Both single-item lookups yield `undefined` when nothing matches. All four are methods of the TypeScript `ActionsManager` class.

```typescript
registerInstance(instance: ActionInstance): void {
  this.instances.set(instance.instanceId, instance);
}
```